**The `passthrough` profile ID must match the create request**

The `passthrough` user profile ID is compared against the create request on each later turn of a Claude API message thread (beta). Adding one, changing it or leaving it out makes the continue request return a 404 `thread_not_found`. Send the same ID on every request of the thread, or send it on none. When the mismatch was accidental, fix the ID and retry the continue request. Replaying the full conversation in a new thread can lose earlier thinking blocks.